A records manager at an engineering firm watches staff download drawings from an internal document server by hand, then drag them into Claude. She wants Claude to move the files itself. Claude Desktop on 3P, version 19.28495.1 or later, can exchange files with managed `http` MCP servers (connectors an administrator deploys to devices) that support it.

Two keys control this, and both are off by default. Setting `mcpFileUploadsEnabled` to `true` lets Claude send files from the session's folders, and in a task also the files the user attached. Setting `mcpFileDownloadsEnabled` to `true` lets Claude save files the servers offer for download.

Neither key works in a HIPAA-ready organization on the Enterprise Admin Console, or in Code sessions on an SSH host. For Code sessions in WSL, both keys need Claude Desktop 20.24353.0 or later.